**A colleague recommends the Claude Opus 5.5 trick for keeping follow-ups focused. What does it do to Claude Fable 5.2?**

Your colleague likely means the two sentences for chat system prompts in the Prompting Claude Opus 5.5 guide. They instruct the model to treat an earlier answer as done and to direct its thinking at the new message. Anthropic tested them on Claude Fable 5.2 at `high` effort and saw two effects. The model thought less on follow-up questions. It also became far less likely to point out mistakes in its earlier answers. The second effect is the one to weigh, because an error from an earlier turn is more likely to go unmentioned.